**Choosing a TinyFish capability: a decision guide**

The TinyFish plugin for Claude rests on three core tools (web search, fetch and the web agent) and also offers website monitoring and direct browser sessions. The nature of the job points to the one that fits.

**The relevant pages are not yet known.** Use web search, which finds relevant pages and news across the public web.

**The pages are known and only need reading.** Use fetch, TinyFish's tool for reading web pages.

**The site has to be operated.** Turn to the web agent, which automates tasks beyond the reach of static fetching. According to its marketplace listing, TinyFish handles automation on real websites, such as:

- navigating pages and clicking through multi-step workflows;
- logging in to websites and account portals;
- filling out and submitting web forms, online applications and job applications;
- extracting structured data that only shows up after real interaction with the page.

**The question is what changes over time.** Set up a recurring monitor. TinyFish can watch either a web page or a search topic, and monitors serve price tracking, change detection, content updates, and alerts when something new appears.

**The browser needs to be controlled directly.** Have TinyFish open a headless cloud browser session. That session comes with CDP access for Playwright, Puppeteer, or Selenium.